Every session that can use a Claude Tag Bundle, a named set of Slack access for Claude, has the Bundle's instructions for Claude added to the session's own instructions. A Terraform configuration can read that text but not set it through the Anthropic provider's `anthropic_beta_claude_tag_bundle` data source, where it appears as the read-only `instructions` attribute. A Bundle without any yields null there.